**FSIG's links to Tool Annotations, Interceptors and Registry groups**

The Financial Services Interest Group (FSIG) of the Model Context Protocol (MCP) community connects to several other groups. It provides requirements to the Tool Annotations IG (Interest Group), since trust and sensitivity annotations bear directly on financial tool exposure. It brings use cases about observing tool calls to the Interceptors WG (Working Group). Its financial supply-chain and admission concerns intersect with the Registry WG's work on server provenance and publishing metadata.